`OfMCPToolset` expects a pointer to `anthropic.BetaManagedAgentsMCPToolsetParams`. Setting this variant on an `anthropic.BetaAgentNewParamsToolUnion` value, the element type of `Tools` in the Go SDK's beta agent parameters, adds the tools of an MCP server to a Claude Managed Agents agent. The toolset refers to its server by name through `MCPServerName`. The server's URL is not written here; it remains in the agent's `MCPServers` declaration.

```go
tool := anthropic.BetaAgentNewParamsToolUnion{
    OfMCPToolset: &anthropic.BetaManagedAgentsMCPToolsetParams{
        MCPServerName: "github",
    },
}
```